# A conversation about replacing a Linked billing operator

Two engineers maintain a product that uses Linked billing, a beta Claude API feature through which customers pay for Claude usage from their own Claude organization. Their OAuth app bills through its operator service account, which they want to replace.

**Mara:** What if we register a fresh app with the new service account and send traffic there?

**Dev:** Our customers' connections wouldn't work there. A connection is valid only for the app that the customer linked, so Linked billing stays on one production app while we offer it.

**Mara:** A second app is still useful for trying things out?

**Dev:** For testing, yes, though it's optional. New apps start in testing, so linking can be tried on a production app with its test users. A separate test app gets its own connections, test users, status and operator service account.

**Mara:** So we change the operator on the existing app. What breaks?

**Dev:** Shortly afterward, calls made as the old account stop billing customers, and so do calls using customer access tokens that we already hold.

**Mara:** And calls as the new account?

**Dev:** Those can still bill linked customers, provided we haven't turned off operator-only authentication. With it off, only customers' own access tokens bill.

**Mara:** Give me the recovery list.

**Dev:** Our back end authenticates as the new account, which must be a member of the app's default workspace. Then we link again every customer whose tokens we use, such as the ones whose agents run in a sandbox.

**Mara:** The rest?

**Dev:** Anyone we bill only as the operator service account needs nothing more.